For two years, a cleanup script at a weather-data startup has managed workspaces in the company's Claude Console organization using a long-lived stored secret. The developer now wants to run it by hand with a short-lived credential from her own admin sign-in, and she would rather not rework the HTTP layer each time the credential changes.

One header format covers both cases. The APIs that manage an organization, such as the Admin API, accept `Bearer <credential>` in the `Authorization` header. The credential can be an Admin API key or an access token with the `org:admin` scope:

```
Authorization: Bearer <credential>
```

An Admin API key has a second option, the `x-api-key` header:

```
x-api-key: <key>
```

If her script already sends the key in `x-api-key`, moving to `Authorization` once lets her swap the key for the token, or back again, by changing only the value.